New product manuals at Aisha's appliance company keep showing up in one of her two search engines and not the other. Her loading script has a separate call for each engine, and someone forgot one of them.

In Claude Academy's course Building with the Claude API, the Python `Retriever` class removes the duplicate calls. The class wraps several indexes, such as `VectorIndex` for semantic search with embeddings and `BM25Index` for lexical search, and holds them in `self._indexes`. Its `add_document` method passes each document to every wrapped index:

```python
def add_document(self, document: Dict[str, Any]):
    for index in self._indexes:
        index.add_document(document)
```

The document is a dictionary. The loop works because every index offers its own `add_document()` method. Aisha's script would call the `Retriever`'s method once per document, and both indexes would receive it.